Retrying `POST /v1/user_profiles/{id}/unlink` with backoff after a `503` works within a day of the first request, with a side effect: it also ends a connection that the customer made in the meantime. Past a day, a repeat can return `200` with an empty list, and it doesn't revoke what's left of the connections that the failed request ended. Those can keep OAuth tokens or billing access. This applies to the Claude API unlink endpoint for Linked billing (Claude Platform OAuth, beta).